For Claude to take actions for a user in an Internet Computer (ICP) app, it works under that user's app-specific identity. If the app already exists, agent access must also have been explicitly enabled by that app. The mechanism that allows Claude to act on someone's behalf this way is Internet Identity, as used by ICP MCP, the Internet Computer integration listed on the Claude marketplace.